`ToolUnionParam` serves as the common wrapper for everything placed in a request's `Tools:` slice in the Anthropic Go SDK. Its `OfTool` field takes a pointer to a custom `ToolParam`, as in `anthropic.ToolUnionParam{OfTool: &t}`. An Anthropic-defined tool uses the `Of*` field matching that tool, such as `OfBashTool20250124` for bash. In this example `t` is a custom `anthropic.ToolParam`.

```go
tools := []anthropic.ToolUnionParam{
    {OfTool: &t},
    {OfBashTool20250124: &anthropic.ToolBash20250124Param{}},
}
```